Suppose a search of a company's platforms turns up a 2023 style guide that disagrees with a 2024 brand update, finds no social media guidelines, or shows terminology that differs from one platform to another. These are conflicting documents, missing critical sections and inconsistent terminology, the three forms of ambiguity that the discovery agent may be unable to settle. The Brand Voice plugin's `discover-brand` skill calls the resulting items open questions.